An infrastructure engineer wants one script to retire every stale rule that connects outside OIDC identities to her Anthropic organization, and she needs to know which of them a script can actually handle.

The answer depends on each federation rule's `oauth_scope` field. With an OAuth token, the Claude API lets a caller manage, and therefore archive, rules whose `oauth_scope` is `workspace:developer` or `workspace:inference`. Rules with any other scope may need a Console session instead.

She can split her list accordingly. The `workspace:developer` and `workspace:inference` rules go to the script, which calls `POST /v1/organizations/federation_rules/{federation_rule_id}/archive` using an OAuth access token that has the `org:admin` scope (Admin API keys are not accepted). The remaining rules she sets aside, since they may have to be handled from a Console session.